**Built-in browser and network controls**

The built-in browser in Claude Desktop on third-party (3P), shown as the **Browser** pane in tasks and Code sessions, loads pages directly from the user's device. As a result, the organization's network proxy, firewall, and DNS filtering apply to those pages. An admin planning a rollout can count these existing network controls as covering the page loads in the pane.